An accounting startup has an agent that reconciles uploaded spreadsheets. It runs on self-hosted Claude Managed Agents on Kubernetes, none of its commands use the network, and the team wants no internet path out of the pods that run them.

Those pods are the sandboxes, and the `closed` egress mode fits: a sandbox reaches your servers and the dispatcher, and no DNS server. In `cma-values.yaml`, swap out the entire `egress` block for this one:

```yaml
egress:
  mode: closed
  closed:
    hosts:
      - name: cma-server.cma-server.svc
        address: 10.96.0.20   # your server's address
  cmaServer:
    pods:
      namespace: cma-server
      matchLabels:
        anthropic.com/role: server
    port: 8400
```

Put the cluster IP of your own server's Service in place of `10.96.0.20`, since the sandbox can't look the name up. The `cmaServer` part opens the path to the server pods on port 8400. With `earlierNames: true` in the server values file, the `name` value uses the Service name `cma-onprem`.